**Raising an output limit from 20000 to 30000 in Python**

A developer whose non-streaming Claude Messages API call uses `max_tokens=20000` wants room for 30000 tokens. Editing the number is not enough, since the new value crosses a line at roughly 21k. Either the limit remains below that line or the call changes form:

```python
with client.messages.stream(
    model="claude-opus-5-6",
    max_tokens=30000,
    messages=[{"role": "user", "content": prompt}],
) as stream:
    for event in stream:
        ...
```

Past that approximate threshold, the Anthropic Python SDK requires streaming, which `client.messages.stream` provides.